**Reviewing a pull request that adds another app's client ID to `audiences` in our self-hosted Claude Managed Agents config. Anything I should push back on?**

Ask where that application's tokens travel. `audiences` is a required field of each `auth.issuers` entry, and it lists the values that the `aud` claim of an incoming token may carry. Adding an application's client ID is the supported way to accept tokens that the application already holds.

The catch is that the server accepts such a token from whoever presents it, and that need not be the application. If the app forwards its tokens to another service, that service could use them against your Claude Managed Agents server. Approve the change only if those tokens go nowhere else.